# Forum answer: "I need a header, but I also still need my message"

**Question.** My code calls `client.messages.create()` in the Anthropic Python SDK. I want the `request-id` response header too. Do I have to give up the typed message object?

**Answer.** No. Insert `.with_raw_response` before the method name. One call then gives you both:

```python
response = client.messages.with_raw_response.create(
    max_tokens=1024,
    messages=[{"role": "user", "content": "Hello, Claude"}],
    model="claude-opus-5-6",
)

print(response.headers.get("request-id"))
message = response.parse()
print(message.content)
```

`response.parse()` hands back exactly what `messages.create()` would have returned. The property is available on resources, such as `client.messages`, and on the client itself.

**Follow-up: what type is `response`?** It is an `APIResponse`. If you need the `httpx2.Response`, read its `.http_response` attribute. On the async client you receive an `AsyncAPIResponse`, and there `.parse()`, `.read()`, `.text()`, and `.json()` all have to be awaited.

**Follow-up: has the body been downloaded when I look at the header?** Yes. `.with_raw_response` reads the entire body at request time. The only exception is a method that streams its result, as happens with `stream=True`.

**Follow-up: I saw `.with_streaming_response` too. Should I use that?** It is the SDK's other property for HTTP-level work, and its job is different. Choose `.with_raw_response` for headers or other metadata. Choose `.with_streaming_response` when you want to stream the response body yourself and decide when it is read. Don't confuse the latter with streaming Claude's output as events, which is a separate feature.